**Q: I see two `claude_artifact_sent_to_partner` rows with the same artifact and the same partner. I was going to collapse them as duplicates. Good idea?**

Compare `claude_artifact_send_id` first. In the Compliance API feed (`GET /v1/compliance/activities`), this activity records a member sending an artifact export to a partner application over a temporary link. Every link that is created gets a new tagged ID in `claude_artifact_send_id`. Two sends of one artifact to one partner are therefore distinct, each with its own send ID and its own activity. If your two rows have different values in that field, they are separate sends, and merging them on artifact plus partner would undercount how many links were created.